Agreeing the plan opens the measured search, in which many latency changes (levers) for a Claude API workload are compared on an eval. The plan names the levers that are in, the levers that are out with a reason beside each, the budget and the cost limit. In about a screenful, it shows what will run, in what order, how long it takes, the price as a range, and what the user will have at the end. A user who named a budget and said not to wait has already agreed to it.